The 20-block lookback window limits how far back Claude's prompt caching looks for a previous cache entry. A single turn that appends more than 20 positions pushes the previous entry out of that window; a run of parallel tool calls collapses to one position in this count. Every request then rewrites the whole conversation to cache. A payload diff shows nothing, because the payloads are byte-identical where they overlap.